**Q: Since the advisor tool is marked eligible for zero data retention, that overrides any per-model retention rule, correct?**

It doesn't. Claude's advisor tool, a beta feature that lets an executor model consult an advisor model mid-generation, is eligible for zero data retention, but restrictions still apply to Covered Models. These models, Claude Opus 5.6 among them, require 30-day data retention unless your organization qualifies to use Covered Models with zero data retention.

Putting Claude Opus 5.6 in the advisor role keeps that rule in force, and the request fails if your organization or workspace doesn't satisfy it. Check two things separately: the tool's eligibility, and whether your chosen advisor is a Covered Model. Claude Opus 5.5 is not one, and it can advise the same executors as Opus 5.6.